# Worked example: a TypeScript code review agent

This example follows the typical workflow documented for Anthropic's Agent SDK Development Plugin, a plugin that creates and verifies Claude Agent SDK applications.

The developer starts with the plugin's creation command and a project name:

```bash
/new-sdk-app code-reviewer-agent
```

In general, `/new-sdk-app` asks about language (TypeScript or Python), the project name when none was given, agent type (coding, business, custom), starting point (minimal, basic, or specific example) and tooling preferences (npm/yarn/pnpm or pip/poetry). Here the name was already supplied, and the example shows these answers:

```
Language: TypeScript
Agent type: Coding agent (code review)
Starting point: Basic agent with common features
```

Because the language is TypeScript, the command type checks the new project and then automatically runs the `agent-sdk-verifier-ts` agent. A Python answer would have led to syntax validation and `agent-sdk-verifier-py` instead.

The TypeScript verifier looks at which SDK version is installed, the configuration in `tsconfig.json`, how the SDK is used and in what patterns, type safety and imports, and how the agent is initialized and configured. It also reviews environment and security (`.env`, API keys), error handling and functionality, and whether the documentation is complete.

With the setup verified, the developer writes the API key to `.env` and starts the agent:

```bash
# Set your API key
echo "ANTHROPIC_API_KEY=your_key_here" > .env

# Run your agent
npm start
```

After later changes to the code, the developer requests another check by asking "Verify my SDK application".